**Q: I moved from PDFs to plain text documents in my Claude API app, and my code that looks for page numbers in citations has nothing to show. What locates the passage now?**

Character positions do. The citations feature in the Claude API describes a passage's location differently depending on the kind of source. For a PDF, each citation gives page numbers through `start_page_number` and `end_page_number`. For a plain text source, meaning a document block whose `source` has `"type": "text"` and `"media_type": "text/plain"`, you get character positions in place of page numbers.

Those positions pinpoint exactly where in the text Claude found each piece of information. Update your display logic to use them for text documents, and keep the page-based logic for PDFs.